"Error: No match found for replacement. Please check your text and try again." is sample wording for one failure of the Claude API's text editor tool (`str_replace_based_edit_tool`). An application sends it when Claude's `str_replace` command, which needs an exact match, corresponds to no text in the file. The message goes in the `content` of a `tool_result` block that also has `"is_error": true`.

```json
{
  "role": "user",
  "content": [
    {
      "type": "tool_result",
      "tool_use_id": "toolu_01A09q90qw90lq917835lq9",
      "content": "Error: No match found for replacement. Please check your text and try again.",
      "is_error": true
    }
  ]
}
```